**Giving users something to watch during long reasoning**

A chat product wants its users to see activity while the model works through a hard problem. Streaming the summary of its reasoning won't cover that period on Claude Sonnet 5.6, which delivers each summary only after the reasoning is complete. The product can signal progress in a different way of its own. It can also swap the summaries for the beta feature offered as their replacement, thinking titles.